`gsc-page-indexing-triage` is a skill in the Claude marketplace plugin Google Search Console – Automations.app, whose 12 skills are read-only. It works with the Page indexing report in Search Console and interprets that report's trends and exclusions by template. In doing so, according to the plugin's listing, it distinguishes expected exclusions from indexing problems.